Getting Claude's help with a self-hosted Claude Managed Agents server starts with a file that comes with the software. Whether the task is configuring the server, running it, or writing client code that connects to it, have Claude read the guide for your version. You install each release yourself, and every release's archive includes a guide for that version under the name `operator-guide.md`.